Rafael's operations script prints the state of his company's AWS bucket after a Claude API call, but the log shows a nested structure where he expected one word. He is calling Activate External Storage, the beta method that verifies a pending bucket in the organization's own cloud account and makes it available. In its example response, `status` is an object, and the word he wants is in its `type` field. The bucket details are nested too, under `provider_config`:

```json
{
  "provider_config": {
    "account_id": "111122223333",
    "bucket_name": "acme-safety-retention",
    "region": "us-east-1",
    "type": "aws"
  },
  "status": {
    "type": "pending_configuration"
  }
}
```

This excerpt omits the other fields. Rafael should log `status.type`, and for an AWS bucket he can read `account_id`, `bucket_name`, `region` and `type` from `provider_config`.